Before launching a language-tutoring app, a developer wants a startup check that prints which of the team's environments the deployed key belongs to. On the Claude API those environments are workspaces, and the workspace ID arrives in an HTTP response header called `anthropic-workspace-id`. The Python SDK exposes headers through the raw response accessor, `with_raw_response`, on a Messages API call.

The `ANTHROPIC_API_KEY` environment variable must hold a key scoped to a single workspace. An Admin API key is the wrong credential for this check.

```python
client = anthropic.Anthropic()

response = client.messages.with_raw_response.create(
    model="claude-opus-5-6",
    max_tokens=1024,
    messages=[{"role": "user", "content": "Hello, Claude"}],
)
workspace_id = response.headers.get("anthropic-workspace-id")
print(f"Workspace ID: {workspace_id}")
```

This request to `claude-opus-5-6` prints a line such as `Workspace ID: wrkspc_01JwQvzr7rXLA5AGx3HKfFUJ`, which the check can compare with the expected production ID.